**Q: I avoid kicking off long jobs in the Code tab on Windows, because an auto-update kills them halfway through. Still true?**

That behavior was changed in Claude Desktop v19.56994.1, released December 22, 2026. The release changed how Claude starts long jobs in local Code sessions on Windows, so that automatic updates wait for those jobs instead of ending them.

The change was described for one case: Windows, and Code sessions that are local, meaning they run on your own computer. If you are on 19.56994.1 and Claude starts a long job in such a session, an automatic update waits for the job.